**If I forget to clean up an Anthropic client, do its connections stay open forever?**

*I create short-lived `Anthropic` objects inside helper functions and never call anything to shut them down.*

By default, the Anthropic Python SDK closes a client's underlying HTTP connections when Python garbage collects the client object, so cleanup happens without any call from you. That is one of three ways a client gets closed. The other two let you choose the moment yourself: call `.close()`, or use the client as a context manager, which closes it on exit.

```python
from anthropic import Anthropic

# Manual
client = Anthropic()
client.close()

# Context manager
with Anthropic() as client:
    message = client.messages.create(
        model="claude-opus-5-6",
        max_tokens=1024,
        messages=[{"role": "user", "content": "Hello"}],
    )
# HTTP client is closed here
```